An agent or developer who wants to check a proposed payment against caller-supplied policy, fetch a signed receipt, or independently verify the evidence in a receipt can do each of these with OnChainDiligence, listed in the Claude marketplace. Holding funds in custody, keeping signing keys and executing the payment all fall outside what it does, according to its listing.